**`/theme` in Claude Code**

`/theme` changes the Claude Code color theme. The choices include `auto`, which matches your terminal's light or dark background; light and dark variants; colorblind-accessible (daltonized) themes; and ANSI themes, which use your terminal's own color palette. Any custom themes from `~/.claude/themes/` or from plugins are offered as well. To create a theme of your own, select **New custom theme…** in the list.